The `metadata-searcher` agent is part of the DataHub Skills plugin in the Claude marketplace. It executes DataHub search, browse and lineage operations, retrieves entity metadata, and returns structured results. Two skills rely on it: `datahub-search` and `datahub-lineage` both use the agent to delegate their catalog queries.